# Self-test: predicting the result of a thread interrupt

Answer each question for Claude Managed Agents (beta, header `managed-agents-2026-04-01`). In a multiagent session each agent works in its own session thread; the primary thread's agent calls subagents, which work in child threads. All questions use this Python SDK call:

```python
client.beta.sessions.events.send(
    session.id,
    events=[{"type": "user.interrupt", "session_thread_id": thread.id}],
)
```

**1. What changes if `session_thread_id` is deleted from the event?**
The event no longer targets one thread. Every non-archived thread in the session is interrupted, the primary thread included.

**2. `thread` is a subagent's thread blocked on `requires_action` with two pending tool calls. What happens to them?**
Both are closed with an error tool result that reads "Tool execution was interrupted before completion. Please retry."

**3. Does the model get a turn to react to those errors?**
No. The model is not sampled. `session.thread_status_idle` is re-emitted directly with `stop_reason: end_turn`.

**4. The same interrupt is sent again, now that the child is idle with `end_turn`. What happens?**
Nothing. An interrupt against a child thread that is idle with `end_turn` or `budget_reached` is a no-op.

**5. `thread` is terminated. Is that a no-op too?**
No. The request returns a 400 error.

**6. The primary thread's agent was waiting on the interrupted child. Does it resume by itself?**
It does not. A child normally sends that agent a report when its turn ends, and an interrupted child skips the report. The waiting agent starts another turn only when something else reaches it, for example a `user.message` or a report from a different thread.